**Permission granted, but calls still rejected**

A developer building an invoice matching agent starts a self-hosted Claude Managed Agents server and sees the model gateway reject its calls. The gateway validates Microsoft Entra ID tokens, and its app registration requires an app role. An administrator assigns the role, yet the rejections continue.

Timing explains it. With `inference.credentials.supplier` set to `azure`, the token is issued to the server's own Azure identity. That identity is set up the same way as for Microsoft Entra ID under the Microsoft Foundry inference provider. A role assigned after the server has started takes effect only when the server obtains another token, so the new permission doesn't apply to the token it already has.

For future deployments, reverse the order. Check whether the gateway's app registration requires an app role, assign that role to the server's Azure identity, and start the server afterward.